**Deepgram found that more Claude use simply meant better code, so they could ease off on testing. Right?**

No. The result was mixed, and Deepgram tightened its testing. In an internal cohort analysis, the speech-model company grouped its developers by how much they used Claude and tracked how often their code was later replaced. Code that stayed in the codebase counted as "durable."

Regular and power Claude users produced durable code at roughly 4–10x the rate of non-users. The heaviest use, however, drove about 9x higher churn. Because of that finding, Deepgram set its test-coverage standards for Claude-generated code higher, not lower. These figures come from Deepgram's own internal study, as reported in Anthropic's customer case study.